**Q: First time with Anthropic's Python SDK. I have an ID starting with `slch_`. How do I see what Claude Tag has saved for that Slack channel?**

Put your Enterprise Admin API key in the `ANTHROPIC_API_KEY` environment variable, then retrieve the channel by that ID:

```python
client = anthropic.Anthropic()

channel = client.beta.organization.claude_tag.slack_channels.retrieve(
    "slch_011CZkZmRt4vNq8sHbYw2KdX"
)

print(channel.settings.enabled)
```

Replace the sample ID with yours. This calls Get Slack Channel in the Claude Tag API, a beta available to Claude Enterprise organizations only. Settings are under `channel.settings`. Because the request doesn't include `include_inherited`, it returns the channel's stored values, and an inherited setting is `null` in the JSON. The printed value may therefore not tell you whether Claude is on.